Investment committee members will find a deal's risks anyway, and credibility matters, so a memo written for them should not minimize those risks. It should instead stay factual and balanced, with an honest account of both the bull and the bear case. That is the position taken in the notes of the ic-memo skill, which drafts private equity investment committee memos and is part of Anthropic's anthropics/financial-services repository.